**Send feedback and `/feedback` in Code sessions**

**Send feedback** and `/feedback` let a user save a report on a Code session in Claude Desktop on third-party (3P), version 20.3155.0 or later. Claude Code puts the user's words and the session's transcript, with known API keys and tokens removed, into a zip file in `~/.claude/feedback-bundles/`. For a session over SSH, that file is written on the remote host. The report isn't sent to Anthropic.